**Year-over-year comparison: is last year's data gone?**

*I want to compare Claude Code usage this September with last September. We kept no copies. I figure usage data expires after a few months, right?*

Not here. Historical data in the Claude Code Analytics API is retained and stays accessible through the API, with no deletion period specified for it. You query a past day exactly like a recent one, by setting `starting_at` to that UTC date in YYYY-MM-DD format.

Each request covers a single day, so a September comparison means 30 dates per year. For each date, follow `next_page` while `has_more` is `true`. The calls are free. The history covers Claude Code usage on the Claude API only, so usage from subscription sign-ins such as Pro or Max won't be in either year.